Zero data retention (ZDR) for Claude Code is the only route to coverage under Anthropic's Business Associate Agreement (BAA) when a Claude Enterprise organization has enabled HIPAA but has not applied the HIPAA configuration to Claude Code (local mode) and Cowork (local mode). With ZDR, Claude Code in the terminal and in the Code tab of Claude Desktop is covered. ZDR is offered to qualified accounts only. In such an organization, Claude Code without ZDR falls outside the BAA, and so does Cowork, although members can still use both products wherever an Owner has them turned on.